A platform engineer asks what his merge rules do when an automated review ends without a result. In Claude Approvals, if a classifier such as `claude/code_review` ends its run with no answer, Approvals stops reading the `override` list at the override that reads it and applies the rule's own verdict. The strict verdict therefore belongs on the rule in `.claude/approvals.yml`, and overrides relax it.

To catch the missing answer, he adds an override that tests for `= error` or `= incomplete`, above the overrides that read the answer:

```yaml
    verdict: { claude: comments, seats: 2 }
    override:
      - { if: "claude/code_review = error OR claude/code_review = incomplete", verdict: { seats: 3 } }
      - { if: "claude/code_review = pass", verdict: { claude: approves, seats: 1 } }
```

He keeps that first override strict, because a pull request's author can force a classifier's result to `error` or `incomplete`, even after an answer such as `fail`.